**`tool_use_id`, `content` and `is_error` on a Claude API tool result**

`tool_use_id` is the field that connects a `tool_result` block to Claude's request: it repeats the `id` of the `tool_use` block being answered. The block's `type` is always `tool_result`. Two further fields are optional. `content` carries what the tool produced, and `is_error` is set to `true` when the tool failed or the call was invalid. A successful weather lookup is returned like this:

```json
{
  "role": "user",
  "content": [
    {
      "type": "tool_result",
      "tool_use_id": "toolu_01A09q90qw90lq917835lq9",
      "content": "15 degrees"
    }
  ]
}
```